A plaintext advisor, such as `claude-opus-4-8`, is an advisor model whose guidance your application can read when using the Claude Messages API advisor tool (beta header `advisor-tool-2026-03-01`). It must also be a model that your executor, the model doing the task, accepts. Some executors accept only advisors that return encrypted advice.

```json
{"type": "advisor_20260301", "name": "advisor", "model": "claude-opus-4-8"}
```